**Forum thread: "How do I let a Claude stream stay quiet for longer in Ruby?"**

**Question.** I stream from `claude-opus-5-6` with the Anthropic Ruby SDK. Which option controls how long a stream may go without sending anything? Also, do I need the long model constant?

**Accepted answer.** The option is `stream_idle_timeout`. Once a stream has started, the SDK by default fails it after 5 minutes with no data. Give the option a number of seconds to pick another limit, or `nil` to drop the limit. It works on the client:

```ruby
anthropic = Anthropic::Client.new(stream_idle_timeout: 600)
```

It also works for one call:

```ruby
stream = anthropic.messages.stream(
  max_tokens: 1024,
  messages: [{role: "user", content: "Hello, Claude"}],
  model: :"claude-opus-5-6",
  request_options: {stream_idle_timeout: nil}
)

stream.text.each do |text|
  print(text)
end
```

Search your code for `timeout:` too, since silence is only one of two limits. If a `timeout` is set on the client or in `request_options`, any stream that runs longer than that value is ended. Setting the idle limit to `nil` leaves that cutoff in force.

As for the model argument, either spelling is permitted. The SDK types its enum parameters as "relaxed", meaning that a constant and its literal value both pass. `:"claude-opus-5-6"` can stand in for `Anthropic::Model::CLAUDE_OPUS_5_6`, just as `service_tier: :auto` can stand in for `Anthropic::MessageCreateParams::ServiceTier::AUTO`. The constants preserve the tagged type information used by the Sorbet type checker, so choose them if your project is type-checked.